A customer email thread can become a QuickBooks estimate or invoice that is ready to send. A user might ask Claude to "create an invoice from my email thread", and the skill meant for that kind of request is email-to-estimate-invoice. It is part of the Claude marketplace plugin "[Retiring] Intuit QuickBooks", which is set to leave the directory on Dec 22, 2026.